**Q: We want to limit which plugin marketplaces people add in Claude Desktop. If I restrict them from the Enterprise Admin Console, do the ones already added disappear?**

They stay, but with reduced reach. In Claude Desktop 20.24353.0 or later, the `strictKnownMarketplaces` and `blockedMarketplaces` settings in the JSON on the console's **Claude Code** page (**Organization settings > Products > Claude Code**) take effect when a user adds a plugin marketplace in the app. Claude Desktop refuses any marketplace that the lists don't allow.

A marketplace that someone added earlier isn't removed. Its plugins keep working in the Claude tab, while Code sessions on that computer don't load them. In the Code tab, a computer's own managed settings can replace these lists, so check those too.